To which endpoint do the zero data retention and HIPAA statuses of Claude's PDF processing attach? A single one is named for both. The zero data retention status holds with restrictions for Covered Models. The HIPAA status holds just for inline PDFs, meaning files included in the Messages API request, and excludes those provided by way of the Files API. The endpoint where these two qualified eligibilities apply on Claude Platform is `/v1/messages`.